**I'm setting up a Zoom WebSockets integration for the first time. Which keys should go in my `.env` file?**

The websockets skill in the partner-built Zoom plugin for Claude, kept in the GitHub repository anthropics/knowledge-work-plugins, lists four standard `.env` keys:

```
ZOOM_CLIENT_ID
ZOOM_CLIENT_SECRET
ZOOM_ACCOUNT_ID
ZOOM_SUBSCRIPTION_ID
```

They are not all needed in the same circumstances. The client ID and client secret are marked as required. The account ID applies in Server-to-Server (S2S) OAuth mode. The subscription ID is needed after setup, once your app has called the subscription API and stored the identifier that it returns.